**Getting the full story on one issue, such as missing change orders**

Sometimes a broad case analysis exposes an issue that deserves closer study, such as two scope changes for which the vendor never issued change orders. The lawyer then wants all the emails and documents tied to those requests, laid out from the initial ask through later disputes. Directing Claude to zoom in on that area in a follow-up prompt is the way to get this additional research.